The mcp-builder skill's MCP Server Evaluation Guide, in Anthropic's anthropics/skills repository, gives four sample question-and-answer pairs as good questions. The GitHub MCP example is a multi-hop question requiring deep exploration, answered `Python`. The Project Management MCP example requires understanding context without keyword matching, answered `Product Manager`. The Issue Tracker MCP example is a complex aggregation requiring multiple steps, answered `alex_eng`. The CRM MCP example requires synthesis across multiple data types, answered `Healthcare`. Each rests on historical or completed data and has one simple, verifiable answer.